**Q: In the config.json for the Zoom Meeting SDK Windows sample, the meeting number should be a bare JSON number without quotes, shouldn't it?**

It is a quoted string. In the Meeting SDK Windows reference of the partner-built Zoom plugin for Claude (Anthropic's knowledge-work-plugins repository), config.json has five fields, and all five are strings: `sdk_jwt`, `meeting_number`, `passcode`, `video_source` and `zak`. The format is shown with sample values:

```json
{
  "sdk_jwt": "eyJhbGciOiJIUzI1NiIsInR5cCI6IkpXVCJ9...",
  "meeting_number": "1234567890",
  "passcode": "abc123",
  "video_source": "Big_Buck_Bunny_720_10s_1MB.mp4",
  "zak": ""
}
```

The sample leaves `zak` as an empty string. The reference's loading code reads `meeting_number` with `.asString()` and only afterwards converts it to a number with `std::stoull`.